**Our response parser grabs block zero and displays it. The request to `claude-opus-5-6` succeeds, so is there anything left to fix?**

The parser needs a change. A Messages API response holds a list of content blocks, and on Claude Opus 5.6 `thinking` blocks can come first. Block zero therefore isn't necessarily the text that you want to display.

Select blocks by their `type` rather than by position. This Python loop takes the `response` returned by `client.messages.create` and prints only the text blocks:

```python
for block in response.content:
    if block.type == "text":
        print(block.text)
```

Leaving `thinking` out of the request doesn't make position safe, because adaptive thinking is on for Claude Opus 5.6 whether you omit the field or set its type to `"adaptive"`.